`AwsBackend` is the Java SDK's way into Claude Platform on AWS, and it is in beta. A build declares two dependencies for it in Gradle or Maven, shown here for Gradle at version 3.27.0:

```kotlin
implementation("com.anthropic:anthropic-java:3.27.0")
implementation("com.anthropic:anthropic-java-aws:3.27.0")
```

The Java SDK reads the region from the environment only when code calls `AwsBackend.fromEnv()`. That method uses the default AWS Region provider chain, so the AWS config file and EC2 instance metadata are checked as well.